# Four ways a model switch fails in Claude Code

A model switch asks a running Claude Code session to use a different model. The request can come from the `/model` command, from the Agent SDK's `setModel()` method, from an app that runs the Claude Code CLI on the user's behalf (the Desktop app is one), or from a device connected through Remote Control. Four error messages mark different points of failure.

**The string is unusable.** `Model "Sonnet5" is not a recognized model id. Did you mean 'claude-sonnet-5'?` means that Claude Code can't use the string as a model. It refuses the switch without sending any request, and the current model stays in place. This message arises with `setModel()`, with apps that run the CLI, and with Remote Control picks.

**The model's existence is unconfirmed.** A name that is neither a model alias nor another spelling accepted locally is verified with a minimal API request. `Model 'claude-opus-9' not found` says Claude Code couldn't confirm that such a model exists, and it is usually the API endpoint's answer.

**The check goes unanswered.** For switches through `setModel()` or an app such as the Desktop app, 15 seconds without a reply to the confirming request produces this message, and the session keeps its model:

```text
Couldn't confirm model "claude-sonnet-5" with the API, so the model was not changed. Try again, or run /model to see available models.
```

**The check is refused.** After `/model <name>`, or a switch requested by a connected app, the API may refuse the verification request for a reason that has no wording of its own, such as a rate limit or a server error. The message gives the HTTP status and the server's explanation, then states that the model is unchanged:

```text
API error: 429 <the server's explanation> · model not changed
```